`Model` is the Claude Messages API type that names the model that will complete the prompt. Its definition lists specific values, among them `"claude-opus-5-6"`, `"claude-sonnet-5-6"` and `"claude-fable-5-2"`, followed by 18 more. Beyond those listed values, the type also accepts a plain string.

```
Model = "claude-opus-5-6" or "claude-sonnet-5-6" or "claude-fable-5-2" or 18 more or string
```